**Q: Is there a Canadian inference profile for Claude on Bedrock? We have teams in both Canadian regions.**

No Canada profile exists. The inference profiles, which route across several regions within one geography, are US, EU, JP, and AU. For the Messages API on Claude in Amazon Bedrock (`bedrock-mantle`), the two Canadian regions differ: `ca-central-1` (Canada Central) offers the Global and US endpoint types, while `ca-west-1` (Calgary) offers Global only.

Elsewhere in the Americas, all four US regions offer Global and US: `us-east-1` (N. Virginia), `us-east-2` (Ohio), `us-west-1` (N. California), and `us-west-2` (Oregon). Of those, N. Virginia, Ohio, and Oregon also allow direct single-region routing. In South America, `sa-east-1` (São Paulo) is Global only.